**Carrying sandbox state across turns in an agentic search loop**

Code-execution state has to survive from one Messages API request to the next, and history older than the latest server-side compaction should be dropped from the message list. The Claude Cookbook's Python agentic search loop handles the first by reusing the container ID and the second through its `truncate_to_last_compaction` helper. It returns on `end_turn` and raises an error on unexpected stop reasons. The loop keeps going on `max_tokens` and on the checkpoint stop reason `pause_turn`.

```python
if getattr(response, "container", None) is not None:
    request["container"] = response.container.id
# after appending the assistant content to messages:
messages[:] = truncate_to_last_compaction(messages)
# after the end_turn branch has returned:
if response.stop_reason not in ("pause_turn", "max_tokens"):
    raise RuntimeError(f"unexpected stop_reason={response.stop_reason}")
```